The `auto` permission policy belongs in the `default_config` of the Claude Managed Agents prebuilt toolset, `agent_toolset_20260401`, and is written like this:

```yaml
permission_policy: {type: auto}
```

Under it, the server sorts every tool call into one of three results. A call judged safe runs, a high-risk call is denied, and a call the server cannot judge is paused. For any tool that a person must review first, `always_ask` is the policy to put on that tool instead.